**Adding a Workspace to an organization through the Claude API**

To set up another Workspace for an organization programmatically, send an HTTP POST request with the Workspace's settings in the body. The `anthropic-version` header may be included or left out, since it is optional for this call. What comes back is a Workspace object, whose `type` is `"workspace"` and whose `id` identifies the new Workspace. The Claude API calls this operation Create Workspace, and its path is `/v1/organizations/workspaces`.

```bash
curl https://api.anthropic.com/v1/organizations/workspaces \
    -H 'Content-Type: application/json' \
    -H "Authorization: Bearer $ANTHROPIC_API_KEY" \
    -d '{"name": "Support Tools"}'
```